Listener flows should be bound early in a Flutter app that uses the Zoom Video SDK, and the reason given is that the integration is strongly event-driven. The SDK's architecture is summed up in two parts, an API surface based on helpers and an event model. This advice and this description of the architecture come from the partner-built Zoom plugin for Claude in anthropics/knowledge-work-plugins, specifically from its skill called zoom-video-sdk-flutter.